`env`, the Claude Code setting for environment variables, has less reach in sessions started by the Claude Desktop app or by a self-hosted environment runner. There, Claude Code ignores the `env` value for most variables that are already set when the session starts. Desktop's local **Code** tab sessions have an exception: managed settings from an admin source can still override some of those variables, such as `CLAUDE_CODE_AUTO_COMPACT_WINDOW`. With Claude Code v2.1.314 or later, they can also override some TLS trust variables, such as `NODE_EXTRA_CA_CERTS`.